Every quarter a consultant compares two competitors by querying one report, then the other, and pasting both results into a memo before writing commentary. He wonders whether one request could cover both documents.

The Claude Cookbook's LlamaIndex ReAct agent tutorial (March 2, 2024, Python) demonstrates this. Its agent, configured with Claude Opus 5.5 as the LLM, has two query engine tools, `lyft_10k` and `uber_10k`, each retrieving from one company's 2021 10-K filing. A ReAct agent repeats a cycle of reasoning, calling a tool and reading the result until it has enough information. The cross-document question was a single call:

```python
response = agent.chat(
    "Compare and contrast the revenue growth of Uber and Lyft in 2021, then give an analysis"
)
```

In the notebook's output, the agent called `lyft_10k`, then `uber_10k`, and merged the two observations into one answer that set the growth figures side by side and added an analysis.